**We switched a Claude Managed Agents environment from `limited` to `unrestricted` for testing. Are the web tools still fenced in by anything on the environment side?**

No. In Managed Agents (beta), only a `limited` environment constrains `web_search` and `web_fetch`, and it does so through its `allowed_hosts` list. If that list is empty, neither tool returns a page or a search result. An `unrestricted` environment places no limit on the two tools, and neither does a self-hosted sandbox, since the web tools run on Anthropic's servers, beyond your firewall. Anthropic recommends setting `allowed_domains` on both tools whichever environment type you use. The field is `allowedDomains` in the Java and PHP SDKs and `AllowedDomains` in C# and Go.